**New to this. How do I pass a setup token to the setup container for a Claude Enterprise MCP tunnel on Docker Compose, and how do I know it worked?**

On the first host, run this from the deployment directory and paste the token at the prompt:

```bash
(
  printf 'Setup token: '; read -rs API_TOKEN; echo
  export API_TOKEN
  docker compose run --rm -T -e API_TOKEN setup </dev/null
)
```

A successful log ends with `init completed successfully`. Setup writes its certificate authority (CA) and the proxy's server certificate to `data/`, and it keeps a CA that it finds there.

When setup needs no token, as with your own CA, `docker compose run --rm -T setup` is enough, unless you got a new setup token. Research preview tunnels need release 3.0.0 or later.